Node.js 22.19 or a later release is needed to inspect an MCP (Model Context Protocol) server in the browser with the Python MCP SDK, even though the server itself is written in Python. The requirement comes from version 2 of the MCP Inspector, which is the version that `mcp dev` now launches, for example when a developer runs `mcp dev mcp_server.py`.